**What `claude doctor` reports about sandbox placeholders, by Claude Code version**

A silent `claude doctor` on a Claude Code version earlier than v2.1.257 doesn't show that a project is free of leftover sandbox placeholders. Killed sessions on those versions left the same empty read-only files, called mask files, but the check didn't flag them. Later versions do, with text that depends on the release: v2.1.309 and newer print `Sandbox mask files left behind at write-deny paths`, while releases before v2.1.309 printed `Stale sandbox mask files left by a killed session`.